The performance disclosure template in the SEC compliance checklist of Anthropic's Claude for Financial Advisors plugin (July 2026 snapshot) reads: "Past performance is not a guarantee of future results. All investing involves risk, including possible loss of principal. Performance shown is net of fees unless otherwise stated. [Benchmark] shown for comparison; you cannot invest directly in an index." Like the other templates in the checklist's disclosures library, it is to be adapted to the firm's approved language.